# Content block delta types in Claude streaming responses

A streamed Claude Messages API response builds each content block from `content_block_delta` events. The `delta` object inside such an event has a `type`, and the type tells a parser which field to read. This passage covers the deltas for tool calls and for thinking.

## Tool input: `input_json_delta`

A `tool_use` block is Claude's request to run a tool, and its input streams as partial JSON strings in the `partial_json` field:

```json
{"type": "content_block_delta","index": 1,"delta": {"type": "input_json_delta","partial_json": "{\"location\": \"San Fra"}}
```

The string in this example breaks off inside a value, so it cannot be parsed alone. The pieces have to be joined first.

## Reasoning: `thinking_delta`

What a `thinking` block streams depends on the `display` setting. Under `display: "summarized"`, the `thinking` field of each delta holds a summary of Claude's thinking:

```json
{
  "type": "content_block_delta",
  "index": 0,
  "delta": {
    "type": "thinking_delta",
    "thinking": "Let me solve this step by step..."
  }
}
```

Under `display: "omitted"`, the events still come, at least one per block, but the `thinking` string is empty in all of them.

Timing depends on the model. Claude Opus 5.6 and Claude Sonnet 5.6 do not stream summaries while thinking is under way. If a block receives a summary, it arrives once that block's thinking has finished. In the meantime a client should treat empty `thinking_delta` events as signs of progress, which keeps it from timing out.

## Closing a thinking block: `signature_delta`

Whichever of the two `display` values is set, the final delta of a `thinking` block is a `signature_delta`. Store its `signature` together with the block.